# Scripts, waits and turns in Managed Agents async tools

Claude Managed Agents (beta, header `managed-agents-2026-04-01`) can run a session with async tools. In such a session, the agent starts scripts, and the scripts make the tool calls. Calls are a script's only route to files, the network and credentials.

The agent cannot bypass scripts. A tool call that it makes outside a script never runs, leaves no event, and returns an error to the agent. Calling a tool that the session lacks, such as one you removed, has the same outcome whether the agent or a script makes the call. A call to a tool of an MCP server that the API couldn't use also fails, with the difference that it can have events.

## When the agent waits

After a response that does nothing but start scripts, or that uses no tool at all, the agent waits. Three things end the wait: output from a script, the end of a script, or the arrival of a message. A call that becomes an MCP Task can end it as well. No wait occurs when a response that starts scripts is cut off or when a script fails to start; the agent continues immediately.

Messages have two origins. You can send one, or one can come from inside the session: a subagent's reply, a follow-up from the primary thread, or the notice that a workflow run ended.

## How long a turn lasts

One turn can cover several messages. It runs until no script is open, unless a stop ends it first. Any message that the agent reads before that point continues the same turn, so the limits on a turn keep counting instead of starting over.